Fine-tuning is currently absent from what the Claude API offers. The term refers to training an already pretrained language model further on additional data. Anyone interested in exploring the option should raise it with their Anthropic contact. Claude itself has been through this process already: it is not a bare language model, because it has been fine-tuned to act as a helpful assistant.